A district's director of educational technology faces staff turnover every term. He needs to give new hires access, cut off people who leave, and find out which campuses are actually using the AI tool the district adopted.

With Claude for Teachers for schools and districts, the school or district administrators manage the accounts themselves. Admins add and remove staff, which handles arrivals and departures. They set policies for the organization. They also see adoption across schools, which answers his question about which campuses are using it. Qualified schools and districts receive Anthropic's suite of Enterprise features, such as role-based access control and single sign-on. These features are provided to schools and districts that qualify, as part of the free Enterprise offering Anthropic made available on August 28, 2026.